Suppose a Claude API application needs only a one-line verdict and keeps receiving several paragraphs, all billed as output tokens. Lowering `max_tokens` would merely cut the text off mid-thought, since the model never sees that cap. The fix belongs in the prompt: state precisely what form the answer must take and, ideally, show a sample answer. This lever is known as specifying the exact output shape.